`external_key.recovered`, from Claude API organization webhooks (beta), might never arrive, so it isn't the confirmation to wait for after fixing a customer-managed encryption key. Repeat the key validation and the Messages API test in each workspace that uses the key. Read a successful test carefully: requests can keep succeeding for up to 1 hour after a key stops working, so send a passing request again an hour after `external_key.failed`.